**Q: I got a `429` while setting up a Slack channel through the Claude Tag API, though we'd barely sent any writes. What's going on, and how long should I back off?**

The limit may be Slack's. In the Claude Tag API, a beta for Claude Enterprise organizations, a request to set up a channel can return `429` because of Slack's own rate limits. That is in addition to the API's budget for changes, which allows a burst of 60 and then 1 per second for your whole organization.

The handling is the same whichever limit caused it. Read the `retry-after` header on the `429` response, wait that many seconds, and then resend the request.